**Digest for a multi-language platform team: what changed status between September 24 and October 1, 2026**

Three items in this window touched the line between early-access and out-of-beta features on Claude Platform. They are listed by who needs to read them.

**For owners of organization scripts.** Admin API methods came out of beta on September 30, 2026. SDK users got them under `client.organization` and CLI users under `ant organization`. The move covered members, invites, organization info, workspaces, API keys, service accounts, rate limits, workload identity federation, customer-managed encryption keys, and compliance settings. Nothing had to be renamed immediately, since the same releases retained `client.beta.organization` and `ant beta:organization`.

Each language has its own version number to pin. The Go service needs Go SDK 1.77.0 and the Java service needs Java SDK 2.67.0. Python tooling needs Python SDK 1.10.0, and the TypeScript console needs TypeScript SDK 0.130.0. The remaining releases were C# SDK 12.52.0, PHP SDK 0.53.0, Ruby SDK 1.75.0, and version 1.37.0 of the `ant` CLI.

**For users of the Compliance API.** On September 24, 2026, the local session endpoints left beta for Claude for Microsoft 365 sessions in Excel, PowerPoint, Word, and Outlook. These sessions have `product_surface` values that begin with `office_agents`. The announcement was limited to that set of sessions.

**For anyone trying Dreams.** The feature gained three supported models on October 1, 2026: Claude Opus 5.5, Claude Fable 5.1, and Claude Sonnet 5.5. The update widened model support only, and Dreams was still labeled a research preview.